`severity` and `is_active` are display fields on each row of `SDKUsageReport.rate_limits.limits` in the TypeScript Agent SDK. `severity` is the server's reading of the row for a meter's color, with values such as `normal`, `warning` or `critical`. `is_active` is `true` on the row that the server picks for a single-value indicator to show. Before Agent SDK v0.3.277, the type declared both fields as optional and nullable, and a row could arrive without them. `SDKUsageReport`, the structured `/usage` report, is experimental and has been exported since v0.3.273.